**I do a lot of content writing. Am I right that the GrowthX plugin for Claude can both help draft articles and check them against our workspace's rules?**

Yes, that matches the plugin's marketplace listing. The GrowthX plugin, described there as "GrowthX for Claude," is used to write and edit briefs and articles, and to check drafts against the workspace's Learned Rules. "Learned Rules" is the listing's own name for the rules that belong to a workspace and that drafts are checked against. Both the writing and the checking happen through the GrowthX connector. So a writer could use the plugin to produce or revise a brief or an article and then have the draft checked against those Learned Rules, according to what the listing at claude.com/marketplace/plugins/growthx says.